An operations lead at an architecture practice tracks how staff adopt projects, skills and shared conversations in Claude. Some employees now run Cowork's features inside claude.ai chat, and she wonders whether she needs new definitions for their numbers.

She can keep her definitions. On a Claude Enterprise plan, List User Activity (`GET /v1/organizations/analytics/users`, key with the `read:analytics` scope) reports that mode, called Chat and Cowork unified, under `chat_cowork_unified_metrics`. Inside its `chat` object, four fields measure exactly what their namesakes in `chat_metrics` measure: `distinct_projects_created_count`, `distinct_projects_used_count`, `distinct_skills_used_count` and `shared_conversations_viewed_count`. The only difference is scope, since they cover activity recorded while members had the unified mode turned on. In date-range mode the created count is exact, while the two "used" counts are approximate (typical error under 2%) and can be null on aggregated rows. The whole object is omitted where Chat and Cowork unified is not available.